**How to list every attachment of a Claude project in Go**

Projects in claude.ai hold related chats along with custom instructions, knowledge base content, and attached files or text documents. Claude Enterprise organizations read them through four Compliance API endpoints: List projects, Get project details, List project attachments, and Get project document content. The calls need a Compliance Access Key with the `read:compliance_user_data` scope.

This function walks List project attachments over plain HTTP:

```go
func attachments(projectID, key string) ([]json.RawMessage, error) {
	base := "https://api.anthropic.com/v1/compliance/apps/projects/" +
		projectID + "/attachments"
	var all []json.RawMessage
	target := base
	for {
		req, err := http.NewRequest("GET", target, nil)
		if err != nil {
			return nil, err
		}
		req.Header.Set("x-api-key", key)
		req.Header.Set("anthropic-version", "2026-10-21")
		resp, err := http.DefaultClient.Do(req)
		if err != nil {
			return nil, err
		}
		if resp.StatusCode != http.StatusOK {
			resp.Body.Close()
			return nil, fmt.Errorf("status %d", resp.StatusCode)
		}
		var body struct {
			Data     []json.RawMessage `json:"data"`
			HasMore  bool              `json:"has_more"`
			NextPage string            `json:"next_page"`
		}
		err = json.NewDecoder(resp.Body).Decode(&body)
		resp.Body.Close()
		if err != nil {
			return nil, err
		}
		all = append(all, body.Data...)
		if !body.HasMore {
			return all, nil
		}
		target = base + "?page=" + url.QueryEscape(body.NextPage)
	}
}
```

The loop exits only when `has_more` is `false`. It never checks the length of `data`, because a page may contain fewer than `limit` entries, or zero, while more remain. The opaque `next_page` token goes back unchanged as the `page` query parameter. List projects pages the same way, and neither list uses the `first_id`/`last_id` cursors of chats and the Activity Feed.

Attachments arrive by `created_at` ascending, and `id` settles ties. The same endpoints also return projects in the new projects experience, in which Claude runs the work in remote sessions, and their attachments are ordered by file path. List projects itself is sorted by creation date, oldest first.